Plugin limits in Claude Tag come as a pair, and both are 200. The request limit covers distinct IDs in a Claude Tag API request (beta, Claude Enterprise organizations only) that adds a plugin to a Bundle; going over returns `400` with `plugin_limit_exceeded`. The session limit covers the plugins that one session loads from all of its Bundles combined. On reaching 200, the session loads no more.